So that each later Claude Code session begins with a shared understanding of a system's design and the reasons behind it, founders should write down the architectural choices they made while building the minimum viable product (MVP). Anthropic places this task at the Launch stage in "The Founder's Playbook: Building an AI-Native Startup," and the place it names for those decisions is a CLAUDE.md file.